Learning Objective and Differentiation Overview are the first two sections of the math teacher plan in the `k12-lesson-differentiation` skill (anthropics/k12-teacher-skills). The objective is carried over from the original lesson and is identical across all tiers. The overview is one short paragraph of at most 3 sentences covering the approach and naming the prerequisite and forward standards by code plus a short gist, never in full text. A state standard returned by the Learning Commons Knowledge Graph is preferred when the state is known and the graph has it; the alternatives are a CCSS proxy referenced in a footnote or a concept-level fallback.